**Counting Tres Finance sub-transactions by group**

Counts per wallet, tag, asset class, action type, or counterparty can all be obtained with one query shape: `subTransaction` with a `groupBy` list, a `COUNT` aggregation on `id`, and an `aggregationLimit`, with results read from `groupedAggregations`.

```graphql
query {
  subTransaction(
    groupBy: ["tx.classification.activity"]
    aggregations: [{field: id, function: COUNT, alias: "count"}]
    aggregationLimit: 100
  ) {
    groupedAggregations { groupKey results { alias value } }
    aggregationPageInfo { hasNextPage totalCount }
  }
}
```

The `aggregationPageInfo` line appears in the queries for tags, asset classes, and wallet by asset class. This is how `tres-erp-rule-suggestions`, in the TRES Finance plugin for Claude Code, assembles its transaction profile.